**`stream_events`, `send_`, `each`: one Managed Agents turn in three Ruby calls**

`stream_events`, `send_` and `each`, called in that order, run a turn on a Claude Managed Agents (beta) session with the Anthropic Ruby SDK. The first opens the server-sent events (SSE) stream, the second posts the `user.message`, and the third iterates over what arrives.

```ruby
stream = client.beta.sessions.events.stream_events(session.id)

client.beta.sessions.events.send_(
  session.id,
  events: [{
    type: "user.message",
    content: [{type: "text", text: "Summarize the repo README"}]
  }]
)

stream.each do |event|
  puts event.type
end
```

The order is fixed by how the stream works: it carries only events that occur after it opens.